A data analyst notices that one wallet appears in his records twice, with the same characters but different capital letters. He worries that an export will list it as two separate counterparties.

EVM addresses, which start with `0x` and have 42 hex characters, can appear in different checksummed, mixed-case forms. The `tres-export-3rd-party-contacts` skill in the TRES Finance plugin for Claude Code therefore always compares addresses in lowercase when it deduplicates. It builds a dictionary keyed by:

```
accountIdentifier.lower()
```

Casing variants collapse into one entry, and their transaction counts and fiat values are accumulated. The lowercase form is used only for comparison. The output preserves the original case, taken from the first occurrence, so the analyst sees a single row for that wallet in the exported XLSX workbook, with its capital letters intact.